**A conversation before a hackathon prototype**

Priya and Tomas have two days to build a demo in which Claude completes tasks on a computer.

**Priya:** Our first task copies prices from three supplier websites into a web dashboard. I assumed that we would use the computer use tool, the one with screenshots and mouse and keyboard control.

**Tomas:** That whole task lives in webpages, so the browser use tool suits it better. Claude would navigate, read and interact with the pages in a browser environment that we run ourselves.

**Priya:** The second task renames layers in a desktop drawing program. A browser can't reach that.

**Tomas:** Computer use fits that one. I'd hoped to put it on Claude Managed Agents.

**Priya:** The tool isn't available there. Every platform that supports it lists the Messages API, and our application has to run each call.

**Tomas:** Then we need a desktop for Claude to act on, and I'd like to see a working setup first.

**Priya:** The `anthropics/claude-quickstarts` repository on GitHub has `computer-use-demo`. It's a complete reference implementation built on Docker and meant as a starting point.

**Tomas:** Do we have to write the loop by hand in our own app?

**Priya:** Not with the Python or TypeScript SDK. Both have a computer toolset class for `computer_toolset_20260801`, though it's in beta. The SDK runs the loop, and it runs the approval callback that we pass in. For the driver, we either start from a partner's or write our own in Python or TypeScript.

**Tomas:** We'll take Python, and one of us reviews Claude's actions and logs after each run.